A financial-modeling assistant reasons through a long conversation on Claude Opus 5.5 until one turn is declined and Claude Opus 5 takes over. The developer wonders whether Claude Opus 5 sees the earlier reasoning, and whether passing it along will cause an error or a charge.

Claude Opus 5 is a permitted fallback model here, one allowed to take over Claude Opus 5.5's refusals. No permitted fallback model can read the thinking of the model that declined, so Claude Opus 5 answers without Claude Opus 5.5's reasoning.

The leftover thinking blocks cause no failure. The Claude API drops any block that the receiving model can't read, raises no error about it, and doesn't bill the dropped blocks. She will get no error to signal the loss, so her design should assume that the fallback answer was made without that reasoning.